**Q: What kinds of everyday jobs can I hand to Claude once my ClickFunnels account is hooked up?**

The ClickFunnels connector's listing in the Claude marketplace names six examples. You can ask Claude to look up contacts, review store orders and check funnel performance, which are all ways of reading what is in your account. You can also ask it to update course content, manage form submissions and draft email campaigns. The listing adds "and more" after these, so the six are illustrations and not the full set. Each request is made conversationally, and Claude works within the workspaces and per-category read/write permissions you granted when connecting ClickFunnels.